**How a sandboxed command in Claude Code can expand its own access**

A command that can edit `~/.claude/settings.json`, a shell startup file, or an executable on `$PATH` is able to grant itself more access than it started with. In the Claude Code sandbox, that becomes possible once filesystem isolation is switched off, because the command's write reach then matches the user's. The exposure persists even with `allowManagedDomainsOnly` turned on. The setting responsible is `sandbox.filesystem.disabled`, which should stay at `false` for any workload that isn't trusted.